Holding down the cost of AI work is the reason one broadband company splits its tasks across three Claude models. The heaviest reasoning goes to Opus, retrieval and summarization go to Haiku, and Sonnet sits between them. This is the practice at Cox Communications, as described in the customer case study that Anthropic published on June 29, 2026.